# Worked example: three sessions on a recipe app

This example follows the multisession software development pattern for Claude's memory tool, in which files under `/memories` carry a project's state between agent sessions. The file names and contents are illustrative.

**Session 1 is the initializer.** No feature work happens until memory is prepared. The session writes a feature checklist that fixes the scope, a pointer to the project's startup script, and a progress log of finished and upcoming work:

```json
{
  "command": "create",
  "path": "/memories/progress.txt",
  "file_text": "Done: nothing yet\nNext: recipe search\n"
}
```

**Session 2 builds recipe search.** Its first act is to read the memory files, and it works on this one feature only. The code gets written, but the session ends before anyone has tested search end to end. Under the pattern, the checklist item stays open, because completion requires end-to-end verification. The closing update says so:

```json
{
  "command": "str_replace",
  "path": "/memories/progress.txt",
  "old_str": "Next: recipe search",
  "new_str": "Next: verify recipe search end to end (code written, unverified)"
}
```

**Session 3 resumes.** Reading the log reveals where things stand, with no need to re-explore the code base or revisit earlier decisions. The session verifies search, marks it complete, and records what was finished and what is left before it ends.

If session 3 runs long, compaction can help. Compaction automatically summarizes the entire conversation on the server as the context window limit approaches, keeping active context small without bookkeeping on the client, while the memory files preserve what must survive the summary. Context editing, which clears specific tool results on the client, also pairs with memory.